If the requested model refuses before producing any output, a streaming client sees the replacement model's ID in the opening event. The same thing occurs with sticky routing. Both situations arise with server-side fallback, the Claude Platform beta (header `server-side-fallback-2026-07-01`) in which the API passes a refused request to a second model, the fallback model, within one call. The opening event in question is `message_start`, and in those two situations it already carries the fallback model instead of the one in the request.